Five is the largest number of to-do items that Claude Code's task list view displays at once. To see everything on a longer checklist, tell Claude "show me all tasks"; to empty it, say "clear all tasks". The list fills only when the session has the task-tracking tools. If you try to open the view before Claude has written any items, nothing visibly changes. The keyboard shortcut that shows and hides this view is `Ctrl+T`.